On other integrations, the developer of a fleet-maintenance dashboard built one long approval link stuffed with scope, state and callback address. He starts doing the same for Claude Platform and wonders how everything fits in the browser URL.

Claude Platform OAuth, in beta, splits this into two steps. First his app sends the full parameter set in a `POST` to the pushed authorization request (PAR) endpoint, `https://auth.claude.com/v1/oauth/par`. The endpoint answers with HTTP 201 and returns `request_uri` and `expires_in`, so code that accepts only 200 as success needs adjusting.

Next, the person's browser goes to the approval page with just two parameters:

```text
https://auth.claude.com/oauth/authorize?client_id=YOUR_CLIENT_ID&request_uri=RETURNED_REQUEST_URI
```

The `client_id` is the app's client ID, and `request_uri` is the value that PAR returned. Nothing else belongs on that link.